A browser that refuses camera or microphone access causes the Zoom Video SDK's `startVideo()` or `startAudio()` to fail. So that the user knows what to change, the Zoom plugin's web guide catches the failure of `await stream.startVideo()` and shows a prompt about browser settings, but only when `error.type` equals `'INSUFFICIENT_PRIVILEGES'`:

```javascript
try {
  await stream.startVideo();
} catch (error) {
  if (error.type === 'INSUFFICIENT_PRIVILEGES') {
    alert('Please allow camera access in browser settings');
  }
}
```